Three Owners share the running of a game studio's Claude Enterprise organization. When artists mention that Anthropic's feature announcements have stopped arriving, one Owner, Sofia, finds that none of the three remembers touching anything. She proposes keeping a shared spreadsheet where they log such changes by hand.

For this setting a record already exists. **Email updates from Anthropic** is the Enterprise switch that turns emails about new features, tips, and occasional offers on or off for members, and each change to it is recorded in the organization's audit log and in the Compliance API. Turning it off and turning it on both count as changes.

Sofia can look for the change in either place. This record is useful because members are not notified when the setting changes, and the switch saves automatically without a confirmation message.